# Final organization export and audit log export

The organization export and the audit log export should each be run a final time while winding down Claude Enterprise after a move to Claude Desktop on 3P (Claude Desktop on a third-party provider). Only the Primary Owner of the Claude Enterprise organization can run an organization export. A removed user's data is still included in the Primary Owner's exports.